**We're on the Team plan and I'm just a regular member. I assumed Claude on-call was Enterprise-only and admin-only. Is that right?**

No on both counts. Claude Tag on-call, which puts Claude on call with your team for incident response in Slack, is available on both the Team and Enterprise plans. On the Team plan, any member of the organization can open `claude.ai/oncall` and run setup, so you don't need a special role to get in.

One limit still applies to you: a change that affects the whole organization saves only if your account has permission to make that change. The role restriction you're thinking of belongs to the Enterprise plan, where only an Owner or a Claude Tag admin can run setup.